**Which headers do I need so Claude can pick up an MCP server after the chat has already started? I use the MCP connector.**

Two beta headers are required together: `inline-tools-2026-09-15`, and one of `mcp-client-2026-09-15` or `mcp-client-2026-11-21`. An MCP client header alone doesn't cover this case.

In the request, define the server's `mcp_toolset` in a `tool_addition` block, the block that a system message uses to give Claude tools mid-conversation. The update is appended at the end of the conversation and stays there on later requests. That matters on Claude models with preserved thinking, where changing the `tools` you already sent can make later thinking invalid and bring a 400 error. Confirm that your platform supports adding an MCP server mid-conversation before you rely on it.